**Isn't `content` just a string on a `user.message` event in a Managed Agents session stream?**

No. In Anthropic's example for the beta Stream Events endpoint (`GET /v1/sessions/{session_id}/events/stream`), `content` is an array of blocks, and the text sits inside a block:

```json
"content": [
  { "text": "Where is my order #1234?", "type": "text" }
]
```

That example `user.message` event, which represents a user message in the session conversation, has four fields. The `id` starts with `sevt_`, as in `sevt_011CZkZGPp1iBcp4kaQSihUm`. The `type` is `"user.message"`. The `content` array holds blocks shaped like `{"type": "text", "text": "..."}`. Finally, `processed_at` is a timestamp, `2026-03-15T10:00:00Z` in the example. To get the user's words, read the `text` field of the text block.